Back when a sports league's stats team first connected Claude to its scoring servers, one setup attempt failed. Now that the connection is being removed, the remains of that attempt are still visible in the cluster, and one object refuses to disappear under Argo CD.

Both leftovers have a fix in the last step of removing an MCP tunnel in Claude Enterprise from Kubernetes. If a failed setup Job or its pods remain, delete the Job and its objects:

```bash
kubectl delete job,sa,role,rolebinding,netpol -n mcp-tunnel \
  --field-selector metadata.name=mcp-tunnel-setup
```

An install with another install name uses that name in place of `mcp-tunnel`.

With Argo CD, when an object stays, remove its `argocd.argoproj.io/hook-finalizer` finalizer, for example with `kubectl edit`. Afterward, `kubectl -n mcp-tunnel get pods,secrets` should show nothing from the install, apart from any renewal pods that stay on Argo CD.